**Q: My TypeScript Agent SDK app lists `TaskOutput` in `disallowedTools` so Claude can't pull results from background tasks. Nothing errors, so I assume it still works?**

It doesn't do anything anymore. Claude Code v2.1.277 removed the `TaskOutput` tool along with its `TaskOutputInput` type. The tool used to retrieve output from a background task that was running or had completed. Claude now gets that output by opening the task's output file with the `Read` tool.

The lack of errors is expected and tells you nothing: a `disallowedTools` entry or a deny rule that still names `TaskOutput` is ignored, and no warning appears. SDK patch numbers track the bundled Claude Code version, so Agent SDK v0.3.277 and later ship without the tool.